# Handoff memo: what switches on Access Transparency

To the incoming administrator,

You will look for a setting that enables Access Transparency, the feature that records each covered view of our data by someone at Anthropic. With Enterprise Frontier Safeguards (EFS) or Enterprise Data Controls (in beta on Claude Platform), it comes on automatically as a result of other workspace changes, and it can't be turned off afterward.

These are the changes that trigger it:

| Change to a workspace | Claude Platform | Claude Models on Google Cloud (Anthropic managed) | Claude Platform on AWS |
| --- | --- | --- | --- |
| Turn on EFS | Yes | Yes | Yes |
| Attach a customer-managed key | Yes | Yes | Yes |
| Turn off Anthropic Human Review | Yes | Yes | Not listed as a trigger |

Anthropic Human Review is the process in which a small, specialized Anthropic team can review what automated safety monitoring finds.

Three points are easy to miss:

1. **Scope is one workspace.** Attaching a customer-managed key to one workspace does nothing for the next one. The remaining workspaces get no records unless Access Transparency is on for the entire organization.
2. **Recording may not start at once.** It begins within 2 hours after Access Transparency turns on.
3. **Offering EFS to customers changes the rules, in one place only.** On any of the three platforms, an organization that offers EFS to its own customers falls under different Access Transparency rules. They apply solely in the organization that carries those customers' traffic.

Before you tell a team that its workspace has records, check which of these changes that particular workspace has had.